After pinning a music licensing lookup agent to `claude-opus-4-5-20251101`, a developer notices that it no longer reasons after each catalogue search, though it did so on Claude Opus 5.6. A teammate proposes trying the same model on a different cloud provider.

Switching providers would not help. Thinking between tool calls is called interleaved thinking, and Claude Opus 4.5 and Claude Haiku 4.5 (`claude-haiku-4-5-20251001`) interleave only when two conditions are met: the request uses extended thinking, which is deprecated, and it uses the interleaved thinking beta, whose beta header is `interleaved-thinking-2025-05-14`. The same rule holds on every supported platform, including the Claude API, Amazon Bedrock, Claude Platform on AWS, Claude Models on Google Cloud and Microsoft Foundry. The developer can add both pieces, or return to a model such as Claude Opus 5.6, where the Messages API has interleaved thinking on by default as part of adaptive thinking.